**Why each Keycloak test has a refused call and a working call**

A Keycloak realm that authorizes a self-hosted Claude Managed Agents deployment is tested by breaking one setting on purpose. Each test makes two tool calls through a test agent. The first follows the change and must leave a specific entry in the session's deployment log. The second follows the undo, repeats the same call, and must succeed. Both start in a new session and use a vault credential that has every scope.

Consider the **Custom audience mapping**, a setting on the **Advanced** tab of the deployment's client that maps the identity provider to the realm's issuer URL, such as `https://keycloak.example.com/realms/tickets`. With that value altered, the log must show an `answer` of `invalid_grant`.

The second call matters here because `invalid_grant` has another possible origin. When a call that must work gets `invalid_grant` or `invalid_client`, the clocks can be responsible: Keycloak and the deployment's servers have to differ by less than 30 seconds. If the call after the undo still gets `invalid_grant`, compare the clocks as one possible cause.

These deliberate breaks aren't confined to the test agent. Altering the **Custom audience mapping**, changing the MCP server's URL in the scopes' mappers, and renaming the claim in the `jwt-claim-enforcer` executor can each stop any agent that uses the realm. The tests have to be repeated after any upgrade, so that repeat belongs in a period when no agent is working.